**Q: My meeting-prep prompt in Claude in Chrome finally works well. How do I stop retyping it?**

Ask Claude to save it as a skill, which is a saved workflow that you can trigger again later. You can give the skill a name and describe what it should do in the same request:

```
Can you save this as a skill? Call it "prep-tomorrow" and have it review my calendar, flag external meetings, and check for missing rooms or links.
```

To run it afterward, type "/" and select it. If you still have the classic side panel of the Claude in Chrome extension, you save a successful prompt as a shortcut instead, using the shortcut icon below the prompt.